A travel-booking agent has two tools: `write_itinerary`, which takes long text, and `reserve_seat`, which takes a few short fields. A shared client library adds the `fine-grained-tool-streaming-2025-05-14` beta header to every Claude API request, and the developer cannot change it yet. They want the itinerary to appear live, but they want reservation arguments checked by the server first.

The header enables fine-grained tool streaming (tool input sent without server-side buffering or JSON validation) only for tools that leave `eager_input_streaming` unset. An explicit `false` keeps buffered streaming for a tool even when the request carries the header. In Python:

```python
{
    "name": "reserve_seat",
    "description": "Reserve a seat on a flight",
    "eager_input_streaming": False,
    "input_schema": {
        "type": "object",
        "properties": {"seat": {"type": "string"}},
        "required": ["seat"],
    },
}
```

The API now buffers and validates each `reserve_seat` parameter value before streaming it, while `write_itinerary` continues to stream unbuffered.